An educator planning an AI Fluency assignment can decide to look at what students produce, at how they made decisions along the way, at how they reflect on their work, or at a mix of these. Those choices correspond to the outcome-based, process-based and reflection-based assignments, which are among the types presented in the Teaching AI Fluency course on Claude Academy.